**Reconnecting to a Managed Agents stream without gaps or duplicates**

*We've run streaming clients for years, so I expect drops. What's the right recovery sequence for a Claude Managed Agents session in Rust, so that we neither miss events nor process one twice?*

There are three steps: reopen the stream, read the history, and skip what you've handled. Both calls are on the beta events resource:

```rust
let events = client.beta().sessions().events();
let mut stream = events.stream(&session.id).await?;
let history = events.list(&session.id).auto_pager();
```

A newly opened stream carries only later events, so the history supplies whatever happened while you were disconnected. It also contains events that you processed before the drop. Keep a record of the event IDs that your client has handled, and ignore any event whose ID is in that record.